**Sample email: asking a Google Workspace administrator to unblock the Claude Console**

**Subject:** Please allow the Claude Console app for the platform team

Hi Dana,

Three of us manage Claude Models on Google Cloud (Anthropic managed), the Claude API that Anthropic runs and that we reach through our Google Cloud project. When we try to open the Claude Console, Google stops us with an "Access blocked" page. Mine shows `admin_policy_enforced`; this kind of block can also show `access_not_configured`.

Google handles the Claude Console as a third-party app, which puts the decision with you as our Workspace administrator. We can't use it until the app is allowed, and whoever makes the change needs the **Service Settings** privilege.

The app isn't configured yet and none of us has filed an access request, so it has to be added as new in the Google Admin console:

1. Open **Security > Access and data control > API controls** and click **Manage App Access**.
2. Click **Configure new app** under **Configured apps**.
3. Paste this client ID, click **Search**, and click the app that comes back:

```text
713353885684-ipfv4m15r2hpjl35kb76napu1lghk3mc.apps.googleusercontent.com
```

4. At **Scope**, you can cover just the holders of `roles/claude.admin`: click **Select org units**, then **Include organizations**, check the Platform unit that all three of us are in, and click **Select**. Leaving the top organizational unit selected would cover everyone instead. Click **Continue**.
5. Pick a level under **Access to Google data** and click **Continue**.
6. Look over the settings and click **Finish**.

We know the change can need as long as 24 hours to apply, so we won't report a problem before that time has passed.

Thanks,
Ravi